Managed Agents on the Claude API supports fast mode, Claude's faster inference configuration, for two models. It is available for Claude Opus 5.5 and in research preview for Claude Opus 5, where access comes through your account manager. You enable it by setting `speed: "fast"` on the agent's model object. Claude Fable 5.2 and Claude Mythos 5.2 are missing from this list: on the Claude API, those two models get fast mode through the Messages API only.